Printing Claude's answer in Java means pulling the text out of a response made of content blocks. With the Anthropic Java SDK, where `response` is the `Message` returned by `client.messages().create(params)`, a short stream pipeline does the job. The filtering step that lets only text blocks through is `flatMap(block -> block.text().stream())`, applied to the stream from `response.content()`:

```java
response.content().stream()
    .flatMap(block -> block.text().stream())
    .forEach(textBlock -> System.out.println(textBlock.text()));
```